**Q: We're on Amazon Bedrock. Can I paste the Claude API model ID into `autoModeClassifierModel`, or does it need a different format?**

It needs your provider's ID. In Claude Desktop on 3P, `autoModeClassifierModel` picks the model for the built-in Auto mode safety check, and its value must be the ID your provider uses for an Anthropic model that it serves. Claude Desktop ignores a value it can recognize as something else, and the Claude API's ID on Amazon Bedrock is exactly such a case. A worse outcome is an ID that gets sent but that the provider refuses: then every action the built-in safety check reviews is blocked. After the built-in check ends for all organizations, the key has no effect in Claude Desktop 19.9903.1 or later.